The retirement date assigned to a deprecated Claude model is the migration deadline. Before it arrives, all usage should move to the recommended replacement that Anthropic names or to another active model. Anthropic's best practices are to check the documentation regularly for deprecation updates, to test applications thoroughly with the newer model well ahead of the date, and to update code to the replacement as soon as possible.